Customers of a flat-pack furniture brand watch assembly help from Claude appear step by step. Sometimes the text halts with an error, and the developer's log shows status 200 or an empty status field. None of the branches written for particular statuses ever ran.

This is how Claude API streaming works. The 200 went out when the stream began, so a later failure has to travel inside the stream as an error event. Its HTTP status is that original 200, or it is missing. A branch for a single status, such as Python's `anthropic.RateLimitError`, can't match it. Neither can a branch for one error code's class, such as `anthropic.EnforcedSpendLimitReachedError`.

The handler should look at `error.type` instead and compare it with the types documented for HTTP errors. With the latest Python SDK, that means catching `anthropic.APIStatusError` and testing, for example, `e.type == "overloaded_error"`. The SDK doesn't retry the request.